A salesperson working from a hotel room cannot get her laptop to behave, and she calls support. Diego, the technician who answers, is already in a conversation with Claude about her device. He wants to connect to her machine quickly without breaking off to set things up elsewhere.

Diego's company uses LogMeIn Resolve, and the Resolve connector for Claude lists starting remote support faster as one of its uses. According to the marketplace listing, it can set up a remote support session and send the invitation without the technician leaving the conversation. The connector's tools also include `close_remote_support_session`. Session actions are not silent: the listing says they are for the user to approve, along with creates and updates. The connector acts on behalf of Diego as the signed-in technician and stays within his existing Resolve permissions.